**I heard the Cookbook's RAG tricks get you 81% accuracy. Will I see that if I run it today?**

Don't count on that exact figure. It comes from the recorded run of the Claude Cookbook guide on Retrieval Augmented Generation (RAG), published July 2, 2024. In that run, a series of targeted improvements over a basic RAG pipeline raised end-to-end accuracy from 71% to 81% and lifted average Mean Reciprocal Rank (MRR) from 0.74 to 0.87. Claude 3 Haiku generated the answers and Claude 3.5 Sonnet acted as the judge, with the Claude Documentation as the knowledge base. Expect different absolute values when you re-run the notebook on current models.